Shell commands and file writes can each be checked by a one-line instruction in a Claude Code plugin. For commands, the matcher `"Bash"` carries the prompt "Validate bash command safety: destructive ops, privilege escalation, network access". For files, the matcher `"Write|Edit"` carries "Validate file write safety: system paths, credentials, path traversal, content secrets". Each hook has `"type": "prompt"`, so an LLM does the evaluation. These are the two `PreToolUse` entries in the example migrated `hooks.json` of the plugin-dev hook migration guide in anthropics/claude-plugins-official.